A developer of a news-summary product hand-writes an HTTP call to `GET /v1/organizations/webhooks` and receives a `404`. The path is spelled correctly, so retyping it doesn't help.

For organization webhooks, a Claude API beta that sends events about an organization to registered endpoints, a `404` has five possible causes:

1. The request lacks the `anthropic-beta: webhooks-2026-10-07` header.
2. Anthropic hasn't turned on organization webhooks for the organization.
3. The organization has HIPAA readiness enabled.
4. The credential is of a kind these requests don't accept.
5. The `webhook_endpoint_id` matches no endpoint in the organization.

The header is worth checking first in hand-written code, because the SDK and the CLI add it automatically. Accepted credentials are an Admin API key, an access token with the `org:admin` scope, or a personal or service account key scoped to the organization. A list request has no ID, so the fifth cause doesn't apply here.